**Q: I'm new to Claude Code and find the spinner tips and the little status words distracting. Can I switch them off?**

Yes, from `/plugin`. Claude Code 2.1.333 (November 30, 2026) turned several interface extras into built-in plugins that you can turn off there: the terminal progress bar, `/radio`, spinner tips and the busy mark in the tab title. In that release the progress bar also began following the tab's busy status.

The words are handled the same way. The spinner and turn-end words became a built-in mod that you can turn off in `/plugin`. Version 2.1.333 also added a Built-in tab to `/plugin`, which lists built-in plugins by group with plain names and shows the ones your organization's settings lock on or off.